Faulty claims in the signature that the backend generates, time skew, and mismatched app credentials are the things to examine when a Zoom Meeting SDK app on Android returns a 401 or a signature error. That mapping is the first branch of the fast decision tree in the Meeting SDK Android 5-Minute Preflight Runbook, a checklist that the Zoom plugin for Claude provides for use before deep debugging.